**One script has to sign MCP tunnel server certs on hosts running both old and new OpenSSL. How should it attach the extensions?**

Write them to a file and pass it with `-extfile`. That approach keeps working on OpenSSL 1.1.x, whereas `-copy_extensions` is available only from OpenSSL 3.0. For a manually provisioned MCP tunnel on Claude Platform (research preview), the file holds the SAN, the authority key identifier and the extended key usage:

```bash
cat > data/tls.ext <<EOF
subjectAltName = DNS:${TUNNEL_DOMAIN},DNS:*.${TUNNEL_DOMAIN}
authorityKeyIdentifier = keyid,issuer
extendedKeyUsage = serverAuth
EOF

openssl x509 -req -in /tmp/server.csr \
  -CA data/ca.crt -CAkey data/ca.key -CAcreateserial \
  -out data/tls.crt -days 90 \
  -extfile data/tls.ext
```

`TUNNEL_DOMAIN` is your tunnel's domain, and `/tmp/server.csr` is the signing request you created for the server key.